When a developer's spend cap on a Claude apps gateway has changed and you need to learn who changed it, the gateway keeps a trail of every spend-limit mutation. It names the person or key responsible, identifies the cap, and shows its state before and after, with the most recent change listed at the top. Admins read this trail through the admin API by calling `GET /v1/organizations/spend_limits/audit`.